The `agent_identity.kms_key` settings point a self-hosted Claude Managed Agents server at an agent-token signing key held in a key management service. `agent_identity.kms_key.provider` (`CMA_AGENT_IDENTITY__KMS_KEY__PROVIDER`) is either `aws_kms` or `gcp_kms`. `agent_identity.kms_key.key` (`CMA_AGENT_IDENTITY__KMS_KEY__KEY`) is required with the provider and identifies the key: an ARN for `aws_kms`, or the resource name of one key version for `gcp_kms`. This option replaces `key_file` and `key_secret`, since only one key location can be set.